**Comparison: failure handling on the REST side and the webhook side of a Zoom integration**

The partner-built Zoom plugin for Claude describes, in "Meeting Details with Event Subscription", an application that both calls Zoom's REST API and receives webhooks, which are event messages delivered to its endpoint. Retries play opposite parts in the two directions.

| | REST API (application calls Zoom) | Webhooks (Zoom calls application) |
|---|---|---|
| Attitude to retries | The application retries on its own | The application returns 200, even on processing errors, to prevent retries |
| Listed failure | 404 on GET /meetings; 401 on an API call | Missing events |
| Stated cause | Invalid meeting ID; expired token | Subscription not active |
| Stated fix | Verify the meeting ID exists; refresh the access token | Check Event Subscriptions in the Zoom Marketplace |

For REST calls, the guide's sample makes up to three attempts by default. It retries on HTTP 429, retries on HTTP 401 if attempts remain, and rethrows everything else:

```javascript
async function getMeetingWithRetry(meetingId, maxRetries = 3) {
  for (let attempt = 1; attempt <= maxRetries; attempt++) {
    try {
      return await getMeetingDetails(meetingId);
    } catch (error) {
      if (error.response?.status === 429) {
        // Rate limited - wait and retry
        const retryAfter = error.response.headers['retry-after'] || 1;
        await new Promise(r => setTimeout(r, retryAfter * 1000));
        continue;
      }
      if (error.response?.status === 401 && attempt < maxRetries) {
        // Token expired - refresh and retry
        await refreshAccessToken();
        continue;
      }
      throw error;
    }
  }
}
```

A 404 matches neither branch, so this function throws it without another try. On the webhook side, the guide also recommends logging every event for audit, debugging and compliance.